**Hand-written and generated paths in anthropic-sdk-typescript**

`src/lib/`, `src/helpers/`, `src/tools/` and `examples/` are the hand-written directories of anthropics/anthropic-sdk-typescript, the official TypeScript SDK for the Claude API. The repository's code generator never touches them. Three methods in `src/resources/beta/messages/messages.ts` are hand-written as well: `stream()`, `parse()` and `toolRunner()`. Under `packages/`, the generator writes each package's `src/`, most of its tests, its `package.json` and its build files, which are:

```
build
tsc-multi.json
tsconfig*.json
vitest.config.mts
tests/vitest-globals.d.ts
```